A furniture retailer's backend turns customer emails into order records, and it hands Claude a JSON schema so that the reply comes back in a fixed shape. While upgrading the `anthropic` Python SDK from 0.x to 1.x, the developer finds that the beta call no longer has the parameter that carried the schema.

In 1.x, `client.beta.messages.create()` has no `output_format` parameter. A raw JSON schema dict for structured output now goes under the `format` key of `output_config`. Here `Order` is the retailer's Pydantic model:

```python
# Before (0.x)
client.beta.messages.create(..., output_format={"type": "json_schema", "schema": Order.model_json_schema()})

# After (1.x)
client.beta.messages.create(..., output_config={"format": {"type": "json_schema", "schema": Order.model_json_schema()}})
```

The dict itself is unchanged. If the call already passes an `output_config`, for example with `effort`, the `format` key is merged into that existing dict.